Checking how much each organization member has spent so far in the period, next to the spend limit in effect for that member, takes one Claude API endpoint. The request `GET /v1/organizations/spend_limits/effective` lists both values per member. Its name in the beta reference is List Effective Spend Limits.